The assistant for a school library looks up books through one external server and reading lists through another. Its developer named the first after its address, `localhost:8080`, and called the second `example-mcp`. Everything ran on Claude Sonnet 5, but requests fail after the model ID changes to Claude Opus 5.6.

The name is the cause. With the MCP connector, each MCP server that a Messages API request uses has a name, and Claude Opus 5.6 rejects some names. `localhost:8080` is one of them: it contains a colon. Short names built only from ASCII letters, digits, hyphens and underscores need no change, so `example-mcp` can stay.

The breaking change applies to migrations from Claude Opus 5.5, 5, 4.8, 4.7, 4.6, 4.5 and 4.1, and from Claude Sonnet 5.5 and 5. Renaming the catalog server to something like `book-catalog` puts it within the safe pattern.